Hannah, a platform administrator, noticed that Claude Code on her laptop recalls her preferences from earlier sessions, while sessions running in the company's self-hosted environment keep no such notes.

The difference comes from the defaults for auto memory, the feature through which Claude writes notes for itself across sessions. Local sessions have it on by default. A session in a self-hosted environment has it off by default, with Claude Tag sessions as the exception to that rule.

To switch it, Hannah opens `/memory` in a session and uses the auto memory toggle, which writes `autoMemoryEnabled` to her user settings in `~/.claude/settings.json`. In a background session, or one started by another Claude Code session, the toggle can switch auto memory off but can't switch it on again.